**Document structure and formatting in Claude's PDF processing**

Claude's PDF processing, available through the Claude API, extends to a document's structure and formatting. When given a PDF, Claude can analyze and understand how the document is organized and formatted, in addition to the words it contains. Structure and formatting are one of four kinds of content that Claude handles in a PDF, the others being text, embedded images and charts, and tables with their data relationships.